**The Bruno plugin for Claude runs locally, correct? And what actually comes with it?**

Correct. The Claude marketplace listing for the Bruno plugin shows one item under "What's included": a connector that is also named Bruno, labeled "Runs on your computer." So the included component is a connector, and it operates on the user's own machine. This matches how the plugin treats your data, because the requests, folders, and environments of your Bruno API collections stay as plain files on that machine. The plugin's purpose is to let you discover, inspect, edit, and run those collections from Claude.